**How to Build a Table for a Pitch Deck Slide**

These steps apply the table guidelines from the pitch-deck skill of the Pitch Agent plugin in Anthropic's anthropics/financial-services repository. The guidelines appear in the skill's reference file formatting-standards.md, as best practices to adapt to the PowerPoint template being used.

1. **Create a real table object.** The reference labels this rule critical and states: "Tables must be actual table objects, NOT text with tab spacing." Tabbed text will never align properly and looks unprofessional. For XML implementation patterns, consult the companion file xml-reference.md.

2. **Set the width.** The table should fill the designated section width so that it does not float in white space.

3. **Align the columns.** Left-align text columns, including both the header and the content. Numeric columns can be center-aligned or right-aligned. Each header takes the alignment of the content in its column.

4. **Format the header row.** Make the text bold, shade the background with the template's brand color, and choose a contrasting text color so that the row is readable.

5. **Format the summary or total row.** Use bold text, add a heavier top border as a separator line, and give the row distinct background shading.

6. **Decide on alternate-row shading.** This step is optional. Light shading on alternate rows improves readability.

7. **Size the text.** Table headers typically run 10-12 pt in bold and the table body 9-11 pt in regular. Any footnotes on the slide are typically 8-9 pt in italic. These are typical ranges, and they should be adjusted to the template's specifications.